An in-house counsel no longer tracks annual report dates himself, since another team took over the job. He asks Claude to remove that part of his saved profile entirely.

Under the `/corporate-legal:customize` skill of the corporate-legal plugin, in Anthropic's claude-for-legal repository, the section is not erased. One of the skill's guardrails tells Claude, "Never delete a section." When a user wants to "remove" something from the practice profile, Claude is to set it to a marker value:

```
[Not configured]
```

Claude is also to explain what that value means for the plugin's behavior. In his case, the annual report calendar, which belongs to the Entity Management module, would remain in the profile marked `[Not configured]`, and he would be told what follows from that.